Legal summarization with Claude streamlines the review of contracts, litigation prep, and regulatory work. The aim is to save time and ensure accuracy in legal processes by extracting key information and expediting research. An example implementation appears in the summarization recipe of the Claude Cookbook, at https://platform.claude.com/cookbook/capabilities-summarization-guide.